# Plain language in clinic correspondence

The client-letter skill, found in the legal-clinic plugin of Anthropic's claude-for-legal repository, runs a plain-language check on the routine letters that law students send to clinic clients. The check follows the standards recorded in the clinic's configuration file, `~/.claude/plugins/config/claude-for-legal/legal-clinic/CLAUDE.md`. It calls for short sentences and no jargon, and it enforces a reading level target.

Some legal terms still turn up in the templates. When a template includes one that the client might not know, the skill directs Claude to explain it on first appearance. The illustration it offers concerns the word "answer": "We filed your 'answer' — that's the document that tells the court your side of the story."

The skill's brief status update template shows how compact such a letter can be. A single line reports what happened, for instance "We sent the demand letter to your landlord on [date]". A single "What's next" line follows, such as "We're waiting for their response". The client is then told, "You don't need to do anything right now. We'll let you know when we do." The letter closes with this sign-off:

```markdown
[Student name]
Law Student, Certified Legal Intern
Under the supervision of [Supervising Attorney]
[Clinic name] | [phone] | [hours]
```

Explaining a term is different from advising on a case, and the skill does only the former. It does not give substantive advice. Once a letter would tell the client "here's what I think about your case" or "here's what you should do," it has stopped being routine. That content goes to `/status client` or to a conversation with the professor first.